New hires at a bakery chain on Claude Enterprise keep asking which permission levels and teams exist, and the wiki page answering them goes stale within weeks. A developer decides to generate the page automatically each night.

The Compliance API has endpoints for this structural data. Organizations, roles, groups and effective organization settings all fall under the `read:compliance_org_data` scope, which is carried by a Compliance Access Key that the primary owner or an organization owner creates in claude.ai. With that scope, the nightly job can read the roles and groups for the wiki.

One boundary affects the design. The people inside each group are not part of that scope: group members belong to `read:compliance_user_data`, along with chats, files and users. If the wiki should also name who is in each group, the developer requests that scope as well.